**One HWND per user in the Zoom Video SDK for Windows**

An HWND is a Windows window handle, and the `video-sdk/windows` skill in the partner-built Zoom plugin (anthropics/knowledge-work-plugins) says a multi-participant layout needs one HWND per user. Each participant gets a separate window or panel, and each participant's video canvas is subscribed to that window alone:

```cpp
HWND selfVideoWindow = CreateWindow(...);   // Your video
HWND user1Window = CreateWindow(...);       // User 1's video
HWND user2Window = CreateWindow(...);       // User 2's video

myself->GetVideoCanvas()->subscribeWithView(selfVideoWindow, ...);
user1->GetVideoCanvas()->subscribeWithView(user1Window, ...);
user2->GetVideoCanvas()->subscribeWithView(user2Window, ...);
```

Here `myself` is the local user, and `user1` and `user2` are the other participants.